Did the agent refuse, or did the session stop for another reason? A C# client of Claude Managed Agents (beta) looks for the answer on the event that announces the session is idle, `BetaManagedAgentsSessionStatusIdleEvent`. A refusal can appear in its `StopDetails`, and `StopReason.Type.Raw()` names the kind of stop, so logging both is useful. One stop reason must not break the read loop: `BetaManagedAgentsSessionRequiresAction`, tested against `StopReason.Value`.

```csharp
if (e.Value is BetaManagedAgentsSessionStatusIdleEvent idle)
{
    Console.WriteLine($"{idle.StopReason.Type.Raw()}: {idle.StopDetails}");
    if (idle.StopReason.Value is BetaManagedAgentsSessionRequiresAction) continue; // keep reading
    break;
}
```